# Questions and answers about Claude Tag Bundle instructions

These answers cover the Claude Tag API, a beta offered only to Claude Enterprise organizations. A Bundle packages access (connectors, repositories, plugins, credentials, domains) that Claude can use in the Slack channels or workspaces where it's attached, and it can carry instructions for Claude.

**Are a Bundle's instructions the same thing as a channel's instructions?**
No. A channel or workspace has its own instructions, set through Claude Tag settings, and a Bundle's text is separate from them.

**Can one Bundle say different things in different channels?**
It can't. All of the places where the Bundle is attached share a single text, so an edit applies to every one of them.

**How is the text replaced from Python?**
Call `update` with the Bundle's `capp_` ID and new text that follows the rules for Bundle instructions. The key needs the `write:claude_tag` scope.

```python
client = anthropic.Anthropic()

bundle = client.beta.organization.claude_tag.bundles.update(
    "capp_011CZkZjLP1cWxj5EtMmdgbq",
    instructions="Look for an open issue before you file one.",
)

print(bundle.instructions)
```

**When does Claude see the new wording?**
In sessions that start after the update. Sessions that began earlier don't get it.

**How are the instructions removed altogether?**
Make the same update request with an empty string: `instructions=""`.

**Does this work for every Bundle?**
No. The API can't change some Bundles, and their contents have to be edited in claude.ai.